**`Field(description="...")` for MCP tool parameters**

`Field` comes from pydantic and describes a single tool parameter in version 1 of the Model Context Protocol (MCP) Python SDK. It is written as the parameter's default in the signature of a function decorated with `@mcp.tool`, where `mcp` is the `FastMCP` server. These field descriptions help Claude understand how to use the tool.

```python
from pydantic import Field

@mcp.tool(
    name="add_ints",
    description="Add two integers together",
)
def tool_fn(
    a=Field(description="First number to add"),
    b=Field(description="Second number to add"),
) -> int:
    return a + b
```